**Q: How does Elation Health's leadership see the future with Anthropic?**

Kyna Fong, CEO and Co-Founder of Elation Health, the primary care electronic health record and billing company, described it as lasting. "We see our relationship with Anthropic as a long-term, strategic partnership centered on bringing clinician-focused AI to primary care," she said in Anthropic's customer story. Fong expected the two companies to deepen their collaboration in three areas: evaluation frameworks, domain-specific prompting patterns, and emerging model capabilities that can further reduce primary care burden. Her comments followed Elation's migration of its Clinical Insights chart summary feature to Claude.